`claude-haiku-5-5` is the single Haiku entry among thirteen Claude 5-generation models that share one capability. Sonnet contributes `claude-sonnet-5`, `claude-sonnet-5-5`, and `claude-sonnet-5-6`, and Opus contributes `claude-opus-5`, `claude-opus-5-5`, and `claude-opus-5-6`. Mythos adds `claude-mythos-5`, `claude-mythos-5-1`, and `claude-mythos-5-2`, while Fable adds `claude-fable-5`, `claude-fable-5-1`, and `claude-fable-5-2`. Together with `claude-mythos-preview`, all of them are supported models for skills, the file-based domain expertise feature of Claude Managed Agents (beta).